**The `diff` mod in Claude Code**

The `diff` mod is a plugin built into Claude Code, and its source is published in the anthropics/claude-code repository under `mods/diff`. A mod is a plugin whose behaviour lives in a hooks module. This one provides the `/diff` command, which opens the session's uncommitted changes in a pane beside the transcript. The pane has one row per changed file, with every file's hunks beneath. Running `/diff` again closes the pane. Each toggle leaves a line in the transcript: `Diff panel shown` or `Diff panel hidden`.